A landscaping owner named Derek is short on time. One of his crew forgot to punch out on Thursday, and Derek wonders why Claude doesn't just pencil in the time the man usually leaves.

The payroll-prep skill in Anthropic's Small Business plugin tells Claude never to fill in a missing clock-out with an estimate. It calls this "the single most damaging thing this skill could do." Its example of the wrong output looks like this:

```
Marcus, Thursday: 6:40 AM – 3:10 PM (estimated out, matches his usual)
8.0 regular hours
```

The danger is that a filled-in punch produces a paycheck that looks completely normal, so nobody checks it. When the guess is low, someone worked for free. When it is high, the owner overpaid and will never know.